A wedding-speech writer launches a free trial that the company funds itself, and the trial spreads quickly. Event planners, who pay for their own Claude usage in the product, seem safe from the surge because their spending lands on their own accounts.

They are only partly separate. With Linked billing, a beta feature of Claude Platform OAuth, usage billed to a customer doesn't count toward the monthly spend cap of the app operator's usage tier. The cap still applies to those requests, though. Once the company's organization reaches it, the Claude API refuses all of its requests with `enforced_spend_limit_reached`, including the ones that bill a planner.

The trial traffic that the company pays for can therefore halt service for paying planners, so that is the usage to track against the tier's cap.